**What Cost Basis Roll Forward is for in TRES Finance**

Cost Basis Roll Forward is described as "The auditor-ready cost basis reconciliation report" in the catalog of tres-report-advisor, the report-recommending skill of the TRES Finance plugin for Claude Code. Its listed uses are period-end cost basis close, reconciling realized gains to the P&L (profit and loss), auditor deliverables made up of a summary plus a breakdown, and tracking unrealized gains. The catalog names Asset Roll Forward, another TRES Finance report, as its quantity-only version.